**Decision guide: does "What If the Odds-Maker Built This" fit the question?**

The skill `what-if-the-odds-maker-built-this` is the only item included in the Claude marketplace plugin "What If the Odds-Maker Built This". A few checks show whether a question matches what its listing describes.

*Are there two sampled groups?* The skill's description says to load it when a decision is based on comparing two sampled groups. A team choosing between two versions of a page, each seen by a sample of visitors, has a question of that shape.

*Is the data only raw counts?* Raw counts are included. The description mentions purchases per visit, signups per visitor and failures per attempt as examples, so a tally of signups against visitors for each group is the kind of input it names.

*What should the answer address?* According to the marketplace listing, the plugin is meant to "run the numbers before the opinion". The topics it lists are expected value, break-even, how much the sample can tell, and the one variable that flips the decision. Someone who wants to know how far a sample can be trusted, or which single input would reverse the choice, is asking about topics on that list.

*Who made it?* Lex from SigmaStudioz made the plugin. Its developer tier on claude.com is Verified, a tier that means Anthropic has verified the identity of the developer behind the plugin.